**Q: How does the Engineering plugin's system-design skill handle the downsides of a design choice?**

It asks for them to be stated openly. The last of the skill's five steps is Trade-off Analysis, and its wording is: "Every decision has trade-offs. Make them explicit."

Five factors are named for consideration: complexity, cost, team familiarity, time to market and maintainability. If a team were choosing between REST and gRPC for an API, for example, this step would call for spelling out how complex and costly each option is, how well the team knows it, how soon it could ship and how maintainable it would be. The skill is part of the Engineering plugin in Anthropic's anthropics/knowledge-work-plugins repository on GitHub.